**MCP protocol version `2026-07-28` and extensions**

Version `2026-07-28` of the Model Context Protocol (MCP) is the version in which extensions, optional additions beyond the core protocol, became an official part of the protocol. Extension negotiation did not begin there, however. Many SDKs, clients and servers had already negotiated extensions on `2025-11-25` and earlier versions, exchanging them during the `initialize` handshake.